**How to run a requested tool and record its result (Claude API, Python)**

These steps start from `response`, the object returned by a Claude API call in which Claude asked to use a tool, and `messages`, the list that holds the conversation. The tool here is a Python function named `get_current_datetime`.

**1. Locate the tool use block by its type.** A tool use block is the part of the response in which Claude names the call it wants. Search for it instead of assuming where it sits:

```python
tool_use = next(b for b in response.content if b.type == "tool_use")
```

Avoid `response.content[1]`. Claude doesn't always write text ahead of the tool use block, so that index can raise an IndexError.

**2. Read the arguments.** `tool_use.input` is a dictionary of the arguments that Claude wants passed to your function.

**3. Call the function.** Because the function takes keyword arguments and not a dictionary, unpack the input with `**`:

```python
get_current_datetime(**tool_use.input)
```

The call returns a time string such as `"15:04:22"`.

**4. Append the result.** After the assistant message containing the tool use block is in `messages`, add a user message that carries a tool result block:

```python
messages.append({
    "role": "user",
    "content": [{
        "type": "tool_result",
        "tool_use_id": tool_use.id,
        "content": "15:04:22",
        "is_error": False
    }]
})
```

The outer `content` is a list of blocks, while the inner `content` is the tool's output. The `tool_use` variable from step 1 supplies both the arguments for the call and the ID for the result.